A developer at an online furniture retailer is writing a small admin job that looks up Slack channels and turns Claude off in some of them. The open question is which credential the job should run with.

The job uses the Claude Tag API, which manages whether Claude is on in Slack and how it behaves. It is in beta and available to Claude Enterprise organizations only. Looking up channels and changing their settings both call for an Enterprise Admin API key.

With the Python SDK, put that key in the `ANTHROPIC_API_KEY` environment variable and create the client with no arguments:

```python
client = anthropic.Anthropic()

page = client.beta.organization.claude_tag.slack_channels.list(
    slack_workspace_id="T01ABCD2EFG",
    slack_channel_id="C05HJKL6MNP",
)
```

The same client and key then serve for `client.beta.organization.claude_tag.slack_channels.update`, which changes the channel's settings.